# Decision guide: write the instructions first, or do the work first?

Claude can take over a recurring job through a skill, which is a set of written instructions that it opens when a job matches. There are two routes to making one.

| | Instructions upfront | Work first, skill second |
|---|---|---|
| Starting point | What you tell Claude to do | A piece of work you have done yourself |
| Your request | You give Claude the instructions | You ask Claude to create a skill that outlines the workflow you just went through |
| Where the rules come from | What you thought to write down | What Claude works out from your work, as corrected by you |

**Giving instructions upfront** relies on your being able to state the rules before you begin. Whatever you think to mention is what Claude has to go on.

**Doing the work first** fits the moment when you have just finished something well and expect to face the same job again. You ask Claude to work out the rules you followed and to save them as a skill, so that you don't have to repeat the whole workflow next time. The advantage of this route is that your own work shows Claude things you would not have thought to write down.

Consider a scientist who tightens wordy paragraphs by instinct and has never listed how. The second route suits her: she rewrites one paragraph, lets Claude draw out the rules, and has them saved as a skill. The Claude Academy course AI Fluency for Scientists (beta) practices this route in its lesson "Do the work, then ask for the skill."